An identifier such as `plugin_01JyHfbRkZvD1gW7oTqXc3Ne`, recognizable by the `plugin_` at its start, is a Plugin ID in the Plugins API that the Claude API offers to Claude Enterprise organizations. To choose which member-owned Plugin's shares to read, a caller places that ID in the URL path. On the List Plugin Shares endpoint, `GET /v1/organizations/plugins/{plugin_id}/shares`, this slot is the `plugin_id` path parameter.